A hotel group's telecom technician wants to manage from a script how the built-in software on its desk phones gets upgraded. He also needs to see which versions are available for an upgrade.

The Zoom Phone API covers this with six operations under the Firmware Update Rules tag, according to the Phone reference in the partner-built Zoom plugin (anthropics/knowledge-work-plugins):

```
GET    /phone/firmware_update_rules            ListFirmwareRules
POST   /phone/firmware_update_rules            AddFirmwareRule
GET    /phone/firmware_update_rules/{ruleId}   GetFirmwareRuleDetail
PATCH  /phone/firmware_update_rules/{ruleId}   UpdateFirmwareRule
DELETE /phone/firmware_update_rules/{ruleId}   DeleteFirmwareUpdateRule
GET    /phone/firmwares                        ListFirmwares
```

`ListFirmwares` lists the updatable firmwares and has its own path, `/phone/firmwares`. The other five work on the rules: he lists or adds them on the collection path, and he reads, updates or deletes one by its `ruleId`. The delete operation is the only one whose ID spells out "FirmwareUpdateRule".